A QA lead's Claude Code cloud session dies with nothing more than `No error output reached the runner`, and the administrator, Kofi, has to find the cause. The session ran in a self-hosted environment (public beta on Team and Enterprise plans) on a runner that launches sessions through a wrapper script Kofi wrote to suppress noisy output.

Kofi first searches the runner's log for this text on a line for the failed session:

```text
child debug log preserved at
```

If the line is there, it gives a path, and he reads the file at that path. It is the debug log written by the session's child process.

He then prepares for the next failure. With a wrapper script or a `command` hook, stderr should stay attached so that the error output is visible the next time a session fails.